**Briefing: evidence and formatting rules in the Market Researcher's competitive-analysis skill**

*What it is.* The Market Researcher agent plugin in Anthropic's GitHub repository anthropics/financial-services includes a skill named competitive-analysis, stored at `plugins/agent-plugins/market-researcher/skills/competitive-analysis/SKILL.md`. It gives Claude a framework for competitive landscape decks, which span market positioning, deep-dives on competitors, comparative analysis and strategic synthesis.

*Which evidence wins.* When sources conflict, the skill applies a five-level ranking. Audited 10-Ks and annual reports come first. Management commentary from earnings calls and investor presentations is second. Sell-side research is third; it offers analyst estimates and helps with private company sizing. Industry reports, with McKinsey and Gartner as the examples, are fourth and serve market sizing and trends. News is last, is limited to recent developments, and must be verified against primary sources.

*How evidence is shown.* Every number carries a citation written as "[Company] [Document] ([Date])". Gaps stay visible: missing data appears as "-" or "N/A" and is never blank, and estimates get an "[E]" flag.

*How it is set on the slide.* The skill wants typography set explicitly and not left to defaults. Sources and footnotes are 14pt gray, table text is 14pt, and body text runs 14-16pt with 14pt as its floor. Section headers are 18-20pt bold and slide titles are 28-32pt bold. An element type keeps the same size across the whole deck. In tables, the header row is light gray and bold, numbers align right and text aligns left. Color is limited to 2-3 muted choices at most, namely navy, gray and one accent, and each color keeps its meaning throughout.